# Why Claude Code exits when managed settings lack approval

If Claude Code quits after your organization's managed settings went unapproved, the exit is the expected result. Without approval, Claude Code shuts down and leaves those settings unapplied. It explains the exit in a single line, which Claude Code groups with its configuration warnings: `Managed settings were not approved; exiting without applying them.`